A ski-rental chain's developer never built a confirmation step for the button that removes uploaded instruction folders. She didn't need one: the Claude API rejected the removal whenever the folder still had revisions, and she treated the rejection as a lock.

That lock belongs to the beta of the Skills API. With the `skills-2025-10-02` header, deleting an Agent Skill returns a 400 error for as long as any version of it exists. Once the header is gone, the same `DELETE /v1/skills/{skill_id}` request succeeds and takes every version of the Skill with it in one call.

```python
client = anthropic.Anthropic()

# Without the beta header: removes the Skill and all of its versions
client.skills.delete(skill_id="skill_01AbCdEfGhIjKlMnOpQrStUv")
```

Before she removes the header from her Python service, she should review each delete call and add a check of her own wherever the beta's refusal was the only safeguard.